**`inference_data_privacy.transcripts_storage`**

`transcripts_storage` sets where copies of a Workspace's transcripts and its cases go, cases being Anthropic's safety findings about those transcripts. It is a sub-field of `inference_data_privacy` in the Claude API's beta Create Workspace endpoint and needs `efs-2026-10-01` in the `anthropic-beta` header. Type `external` sends the copies, once the attach takes effect, to the External Storage named by `external_storage_id`. Type `internal`, the default, means no External Storage, so no copies are made.

```json
{
  "name": "Support",
  "inference_data_privacy": {
    "transcripts_storage": {"type": "external", "external_storage_id": "estrg_..."}
  }
}
```